**Why several requests can count as one turn with Claude thinking**

Suppose a user asks Claude Opus 5.5 about the weather in Paris, with thinking on and a `get_weather` tool available:

```text
User:      What's the weather in Paris?
Assistant: [thinking] [tool_use: get_weather]
User:      [tool_result: 20°C, sunny]
Assistant: [thinking] [text: It's 20°C and sunny in Paris.]
```

Two API requests and two user messages appear here, yet the second user message only carries a tool result, so it starts nothing new. The work finishes when the model states its complete answer. The Claude API treats this whole sequence as one assistant turn, regardless of the request count.